`aws-external-anthropic:UpdateSession` is the permission behind every write to a sub-resource of a Claude Managed Agents session on Claude Platform on AWS. The following routes require it:

```text
POST   /v1/sessions/{id}/events
POST   /v1/sessions/{id}/resources
POST   /v1/sessions/{id}/resources/{id}
DELETE /v1/sessions/{id}/resources/{id}
POST   /v1/sessions/{id}/threads/{id}/archive
```

The last two lines are easy to misread. Although one is a delete and the other an archive, neither maps to `DeleteSession` or `ArchiveSession`, which authorize deleting or archiving the session itself. CloudTrail classifies all five routes as Data events.